A job-board company tags postings with message batches. Its status widget shows one screenful of batches, while a monthly export needs every batch. The developer wonders whether the two need separate fetching code.

List methods in the Claude API are paginated, and the Anthropic TypeScript SDK lets the same call be read in two ways. For the export, `for await ... of` walks through items on all pages and requests further pages automatically:

```typescript
const all = [];
for await (const batch of client.messages.batches.list({ limit: 20 })) {
  all.push(batch);
}
```

For the widget, awaiting the call returns a single page, with its items in `page.data`:

```typescript
const page = await client.messages.batches.list({ limit: 20 });
for (const batch of page.data) {
  console.log(batch);
}
```

The export loop keeps going past the first page, whereas the widget code sees only that page.